**`execution_identity` for callers signed in as an IAM role**

`execution_identity` is where a caller who signs in as an IAM role should name the role for a new Claude Managed Agents session on Amazon Bedrock (beta). Leaving out both this field and its older name `role_arn` has three possible results: Amazon Bedrock can add a role, the session can take the agent's `execution_identity`, or the request can fail with a 400 error. Naming the role is how you can be sure of it.

```json
"execution_identity": {"type": "aws_role", "role_arn": "<role ARN>"}
```